Translators at an appliance maker work in a vendor's Claude-based manual editor. The vendor asked the company to apply to Anthropic so that certain models can run without the usual retention, and the integrating developer wants to know what has to be true for that to work.

The relevant benefit is the data retention exemption. Covered Models are the models that require data retention. Once Anthropic approves a company that applied from a vendor's link, the company's requests through that vendor can run those models under the vendor's Legacy zero data retention (Legacy ZDR).

Three limits apply. The vendor must have Legacy ZDR and must have completed its own steps with Anthropic, so the developer should check both with the vendor. Approval covers only the company's internal use. Cyber Verification Program requests aren't covered by the exemption.